# How to manage a memory store on Amazon Bedrock

These steps cover the store-level operations in the beta Memory Stores API of Claude Managed Agents for Amazon Bedrock. A memory store is the resource that holds memories, and `{memory_store_id}` in the paths below stands for its identifier.

1. **Create the store.** Send `POST /anthropic/v1/memory_stores`. The store's backend, typed as `BetaManagedAgentsMemoryStoreBackend`, determines where its memories are kept. It is set at this point and never changed afterward.

2. **Find the store among others.** Send `GET /anthropic/v1/memory_stores`. Each entry in the list is a `BetaManagedAgentsBedrockMemoryStoreListItem`, which carries only a limited set of fields.

3. **Read the fields that the list omits.** Take the store's `id` and send `GET /anthropic/v1/memory_stores/{memory_store_id}`. Retrieval is the way to see fields such as `description`, `metadata` and `backend`.

4. **Update the store.** Use the same path with POST: `POST /anthropic/v1/memory_stores/{memory_store_id}`. Because the backend is fixed at creation, an update does not alter it.

5. **Archive or delete the store.** These are two operations with separate endpoints. Archiving is a POST to the store's path with `/archive` appended, while deletion uses the DELETE method on the store's own path.

```
POST   /anthropic/v1/memory_stores/{memory_store_id}/archive
DELETE /anthropic/v1/memory_stores/{memory_store_id}
```

Steps 3, 4 and the deletion in step 5 share one path and differ only in HTTP method: GET retrieves, POST updates and DELETE deletes.